Organization setup and a credential for onboarding calls are two of the four prerequisites for Enterprise Frontier Safeguards (EFS) onboarding, the others being Anthropic's eligibility list and the matching script. Setup means that the platform's organization is set up to offer EFS. The credential needs the Developer role or higher, and it has to come from the organization that carries the customers' traffic.